Searching application logs by timestamp is how a developer of a museum audio-guide chatbot tries to reconstruct a flagged exchange that the API won't hand over. It's slow, and he isn't sure he has the right conversation.

There may be a better place to look first. When the Safety Cases API on Claude Platform won't return a flagged message, check whether the workspace has a Case bucket. If it does, look in that bucket for the message's Transcript. The Safety Case file records where it is, in `transcripts[].object_key`. With the file parsed into a Python dictionary named `case_file`, this prints the locations:

```python
for transcript in case_file["transcripts"]:
    print(transcript["object_key"])
```

His own logs are the fallback when there is no Transcript. In both cases, he still responds to the Safety Case within its 7 days.